**Why an SDK v2 MCP server over HTTP scales horizontally**

An HTTP server written with v2 of the MCP TypeScript SDK holds no state from one request to the next, and for that reason it scales horizontally without changes. The cause is how often the server factory runs: every HTTP request triggers its own call when the factory is passed as `createMcpHandler(createServer)`. Over stdio the count is different, since `serveStdio(createServer)` invokes the factory a single time for the connection. Both transports can live in the same file, and the mcp-builder skill's Node/TypeScript v2 guide has a complete example that reads the environment variable `TRANSPORT` to choose between them.